Kwame administers Claude for a retail chain whose models run on Amazon Bedrock. He copied a model name from a friend's Claude API project to pick the reviewer of Claude's actions, and nothing changed.

In Claude Desktop on 3P, `autoModeClassifierModel` sets the model for the built-in safety check in Auto mode. Its value must be the provider's ID for an Anthropic model that the provider serves. Claude Desktop ignores a value that it can tell is something else, and the Claude API's ID on Amazon Bedrock is one such value. Kwame needs Bedrock's form of the ID, such as `us.anthropic.claude-sonnet-5` with his region's prefix for Claude Sonnet 5. A wrong ID can also do more damage than being ignored: if the provider refuses the ID, every action that the built-in safety check reviews is blocked.